**Is the 1-hour cache on Claude Fable 5.2 pricier than the 5-minute one? Trying to work out the numbers for a big prompt that my agent reuses.**

Writing to it is. Prompt caching bills separately for storing prompt tokens (a cache write) and for reusing them (a cache read). On Claude Fable 5.2, per million tokens (MTok):

- 5-minute cache write: $10
- 1-hour cache write: $16
- Cache read: $0.20

Compare those with the model's $8 base input price. Both kinds of write cost more than ordinary input, while a read costs 2.5% of it. For a 500,000-token prompt, that's $5 for a 5-minute write, $8 for a 1-hour write, and $0.10 per read. The 2.5% ratio isn't universal, because cache read pricing differs by Claude model.